Placement matters when agent code on the Claude API adds its own text to a conversation. With some Claude models, text inside a tool result or immediately following one is treated as a possible prompt injection. Because the behavior is model-specific, the migration guidance for the model in use should be read first. The limits exposed to this risk are the model-visible ones, called signals, including the elapsed-time clock and the last-call message.